**Spotting cut-off advice even when it is encrypted**

Advice returned as `advisor_redacted_result` arrives as encrypted content, yet an application can still learn that it ran into the cap. The same check works for the plaintext `advisor_result` variant and for any advisor model, so one code path covers both. After a hit, choose between a higher cap and letting the executor, the model doing the task, continue with partial guidance. Look for `"stop_reason": "max_tokens"` in the `advisor_tool_result` content. The beta advisor tool (`advisor_20260301`, Claude Messages API) emits it only if its definition sets `max_tokens`.